# Troubleshooting error responses from the local session messages endpoint

A local session is a conversation with Claude that runs on a user's machine, such as Claude Code in a terminal. Claude Enterprise organizations read its transcript through the Compliance API at `GET /v1/compliance/apps/sessions/local/{session_id}/messages`, using a Compliance Access Key with the `read:compliance_user_data` scope. Coverage of some products is in beta. The failures below call for different responses.

**400, with a message that the page is too large to read.** Very large sessions can produce this. Sending the same request again is the wrong move. When the failed call used `order=desc`, start over in the default oldest-first direction: drop `order`, drop `page`, and give your HTTP client a request timeout of 5 minutes or more.

**400 on the session ID.** A malformed ID also returns 400, so read the error message before choosing a fix.

**429 with `error.details.error_code` set to `transcript_read_server_busy`.** This one also appears on very large sessions, and it is no sign that your organization went over a rate limit. Sleep for the number of seconds given in `retry-after` and repeat the identical request, including its `page` value if there was one.

**503 Service Unavailable.** One cause is a customer-managed encryption key that cannot be used. The request itself fails in that case. A message-level reason named `cmek_key_revoked` is reserved for unavailable keys, and although it is not returned today, your parser should accept it.

**404 Not Found.** Four situations share this status:

- Every call in the session has aged past the retention period.
- No such session exists.
- The session belongs to an organization that your key cannot read.
- Zero data retention is in effect for the session.

Partial aging is not an error. If only the earliest calls expired, you receive the retained messages, preceded by one `content_unavailable` placeholder whose `reason` is `retention_elapsed`.